Noor, a new developer at a travel-booking company, opens a pull request and sees that two people must approve it, while a teammate's similar change yesterday needed one. She suspects an automated risk rating is behind the difference and wants to see what it said.

Her company uses Claude Approvals (public beta, Team and Enterprise plans), in which a rule can depend on a classifier, a named question about the change with defined answers. The answer helps decide who has to approve. Noor can read it in Claude's comment on her pull request, under the heading **Classifier results**. If the rule relaxes the requirement only when `repo/change_risk = low` and her change was rated `medium`, that explains the second approver.

There is one exception. The answer doesn't show under **Classifier results** when a `reuse` condition reads it. `reuse` is the policy key that says what continues to count after a push.